**Testing a planned AI practice against policy on six points**

Before a team starts a new AI practice, counsel may want to know where the existing AI policy and use case registry already cover it, where they leave a gap, and where they conflict with it. Six checks frame that comparison: human oversight, vendor data use, disclosure to affected parties, automated decisions, scope of AI use, and use case category. Results go in a diff table whose verdict column reads 🟢 Covered, 🟡 Gap or 🔴 Conflict. This is the direct query mode of `policy-monitor`, a skill in the `ai-governance-legal` AI Governance plugin from anthropics/claude-for-legal.